Paybooc is a plugin listed in the Claude marketplace on claude.com, and it can be added to Claude from its listing page. What it provides is Paybooc Shopping Rewards links and reward rates for partner online stores. In other words, it supplies a link into a participating shop through the Paybooc rewards program, together with the rate that this shop offers.